On Claude Platform on AWS, the Usage and Cost Analytics API (beta) authenticates requests with the platform's own credentials. Claude Models on Google Cloud (Anthropic managed) follows the same rule with its own credentials. On these two cloud platforms, platform credentials stand in for what is sent elsewhere: Admin API credentials from Claude Console organizations, and keys with the `read:analytics` scope from Claude Enterprise organizations.